**Environment variables of local MCP servers in an export**

Environment variable values for local MCP servers are left empty when a user exports their data from Claude Desktop on third-party (3P). After the import on the new device, the user has to enter them in the config file. Until that is done, a server might not work, or it might run without a limit that the user had set in a variable. The original values can be read from the same config file on the old device.